**Q: Can I tailor an /ask-the-company skill in Claude Cowork to our stack, or do I get whatever Claude generates?**

You can tailor it, and you do so by talking with Claude. The /ask-the-company skill is the saved version of an internal agent that answers engineers' questions, and as you build it you can layer in four things:

- which spaces and repos to search first
- the "I'm not sure" threshold
- the tone of the answers
- the systems that are off-limits

A few minutes of conversation is enough, and the skill reflects your stack from then on. Do this once Claude is answering your test questions well, then review the skill and save it if Claude hasn't already.